# Decision Guide: Handling Inflow Data in cash-flow-snapshot

This guide covers four decisions that the cash-flow-snapshot skill, in Anthropic's Small Business plugin, tells Claude how to make when building a forecast. The rules come from the skill's gotchas.md reference file.

**Is the data a CSV export?**
If so, exact column names should not be required. Claude is told to fuzzy-match the headers along these lines: date → transaction date → txn date; amount → debit/credit; type → category → account type. It then shows the header row to the user and confirms the mapping before any computation, on the reasoning that one question beats a silent wrong forecast.

**Does the connector expose `balance_due` for QuickBooks accounts receivable (AR) rows?**
- Yes: filter the rows to `balance_due > 0` before computing inflows.
- No: take the invoice total, subtract known PayPal/Stripe settlements, and include the invoice only after that subtraction.

**Do receipts come through PayPal?**
Settlement lag, the gap between a transaction and its completion, is to be computed from actual `transaction_date` → `completed_date` pairs in the PayPal transaction history. The computed mean and standard deviation are used per customer or transaction type.

**What is the mean payment lag?**
The confidence band formula divides the standard deviation by the mean lag, so the size of the mean decides whether the division is carried out.
- At ≤ 1 day: set `band_pct` to 5% (low variance, near-immediate settlement) and don't attempt the division. A mean of 0, as with immediate-payment customers like Square POS, would otherwise cause a divide-by-zero error or an infinite band.
- Above 1 day: the 5% special case does not apply.